**I've been a developer for years and thought an OAuth token from the Claude Science desktop app was mine to use however I liked. Were there limits, and would Anthropic warn me before acting?**

There were limits, and no warning is promised. Under the legal terms stated for the now-closed Claude Science desktop app, OAuth authentication is intended exclusively for purchasers of Claude Pro, Max, Team and Enterprise subscription plans. It is designed to support ordinary use of Claude Science and other native Anthropic applications. Anthropic reserves the right to take measures to enforce these restrictions and may do so without prior notice. If you're unsure whether an authentication method is permitted for your use case, contact Anthropic's sales team at anthropic.com/contact-sales.